**Q: What do I need to give Claude for a lit review map? Is a list of titles enough?**

The required context is the papers themselves or a consolidated notes file, such as a PDF of your paper notes, attached to the Claude conversation. A bare list of titles gives Claude little to work from. The more of each paper it can see, including the abstract, the claims and who is cited, the more the map reflects what those papers contain. With less, the map leans toward a generic reading of the field. If you are compiling notes for this purpose, include those three things for each paper before you ask Claude to draw the clusters and the disagreements between them.